Which function or endpoint should an eval script call when it runs test inputs through a Claude app? Two pressures decide it. The call should follow the production path as far as possible, and it must do no harm when repeated N times back to back. If invoking the app's real entry point directly satisfies both, that option is available with no wrapper at all. The claude-api skill's build-eval workflow states the choice as a rule: pick the invocation closest to production that remains safe to run N times in a row.